The log entry template in the `client-comms/` folder of Anthropic's `legal-clinic` plugin (Claude for Law School Clinics) opens with a heading that gives the date and time, the direction (in or out) and the medium of a client contact. Three fields follow: the student involved, the person on the client side, and the duration or length. The client-side person can be the client or a third party such as opposing counsel.

```markdown
## [YYYY-MM-DD HH:MM] — [in / out] — [medium]

**Who (student):** [name]
**Who (client side):** [client name, or third-party if call from opposing counsel/etc]
**Duration / length:** [10 min call | 3-paragraph email | 2-page letter]
```